**Question: We're planning to load an archive of roughly 300 GB into Claude's file storage, and one item in it is 700 MB. Will all of that fit?**

The archive's total fits within the storage limit, but the 700 MB item is too large. The Claude Files API, where you upload files and then reference them by `file_id` in Messages API requests, has two limits. A single file can be at most 500 MB, and total storage is 1 TB per organization.

Because the 1 TB figure applies to the organization, count whatever your colleagues have already stored alongside your 300 GB. Files remain until they are deleted or reach their optional expiry. These uploads aren't an option on Amazon Bedrock or Google Vertex AI, where the Files API is not available.